`usage.iterations` in a Claude API response lists other model calls as entries: compaction summaries, advisor calls made by the advisor tool, and attempts that ran before a server-side fallback. These calls are excluded from both `usage.output_tokens` and `usage.output_tokens_details.thinking_tokens`, the count of output tokens used for Claude's thinking. The entries in `usage.iterations` don't report a thinking count of their own.